**Three context-management primitives for long-running agents on the Claude API**

A long-running agent accumulates tool results, model reasoning and user messages until it reaches the token limit or pays for context that no longer helps. The Claude Cookbook notebook on context engineering, published March 20, 2026, examines three primitives with first-party Claude API support, each aimed at a different slice of that problem:

- **Compaction** compresses conversational history into a summary so the agent can keep going.
- **Tool-result clearing** drops old tool output that can be fetched again, while keeping the record that the call happened.
- **The memory tool** lets the agent write to persistent external storage, so knowledge survives across sessions.

Because they attack different slices, the ones that matter for a given agent depend on where its context growth actually comes from. Two workloads show the contrast.

When the context is mostly dialogue, the conversation itself is what grows, and compaction is the primitive worth trying first. Its known risk is that specific figures get summarized away, so a number mentioned early in the exchange may be missing after the summary replaces those turns.

When work stretches over days or weeks, the difficulty is continuity, and the memory tool is the first candidate. It comes with two costs to monitor: the overhead of the extra tool calls, and memory that goes stale when the underlying facts change.

These pairings of workload and primitive are hypotheses to test on a specific agent. They are not settled answers, because every workload has quirks that a general mapping cannot capture.